**Picking up work that was claimed and then abandoned**

A freight company plans delivery routes with Claude Managed Agents (beta), running the tools in a self-hosted sandbox environment. Its Python dispatchers run on machines that sometimes restart abruptly. The developer worries about a dispatcher that grabs a job from the queue and dies before acknowledging it, and he has started sketching a separate table to track such orphans.

The work poller handles this case with an option. The poller, `work.poller()` in Python, is the SDK helper that polls the work queue and passes each claimed session to your code. Its `reclaim_older_than_ms` option reclaims work items that were claimed but never acknowledged within the given number of milliseconds. A value of `30000`, for example, reclaims items left unacknowledged for 30 seconds. The TypeScript name is `reclaimOlderThanMs`, and the Go name is `ReclaimOlderThanMs`.